**Q: A teammate keeps telling me to "debug with Claude," but I don't know where that actually happens. What are my options?**

Anthropic's October 2025 article "Fix software bugs faster with Claude" lays out two. The first is Claude.ai, described there as a free web interface that works from any browser, desktop or mobile. You paste in stack traces, describe the bug, and get quick analysis with specific hypotheses and investigation paths. The second is Claude Code, a command line tool for agentic coding, meaning that it works through multi-step workflows autonomously. Anthropic says developers of all skill levels can bring assistants like these into their debugging workflows.